# Questions and Answers: Claude Skills for Developers Who Know Tools and MCP

**I already use tools and MCP (Model Context Protocol). What is a Skill?**
It is an organized package that equips Claude for a specific kind of task. Inside are instructions, executable code and resources. Claude can discover a Skill and load it dynamically, which is why Skills are described as "expertise packages."

**How does a Skill differ from a single tool?**
A Skill operates at a higher level. It combines three things in one package, namely the instructions for doing the task, the code, and the supporting resources.

**Why include code, when Claude can write its own?**
The helper scripts in a Skill are proven and pre-tested. Claude can use them immediately, so it spends no time generating a solution from scratch. Relying on working scripts also means fewer errors and more consistent results from one run to the next.

**Does a Skill work without any tools enabled?**
No. Skills require the code execution tool. A request that uses a Skill must have it enabled, and in a typical file-creation workflow Claude uses code execution to produce the file.

**Am I limited to one Skill at a time?**
Multiple Skills can work together in a single request, which is how they handle complex workflows.

**Where can I practice?**
The Claude Cookbook tutorial "Introduction to Claude Skills", published October 14, 2025, is a Python notebook with quick starts for Excel, PowerPoint and PDF.